A market research dashboard logs the printed output of any code that Claude runs while answering a question. The logger reads `stdout` from each result, and on some responses it crashes because the field is missing.

The cause is the shape of one result on the Claude API. A `code_execution_tool_result` block holds code execution output, and it is possible when another tool in the request lists code execution in its `allowed_callers`, as `web_search_20260209` and later versions of the web search tool do by default. Inside that block there can be an `encrypted_code_execution_result`, which has an `encrypted_stdout` field instead of `stdout`. The fix is to check which kind of result the block contains before reading from it. When it is an `encrypted_code_execution_result`, the logger should expect `encrypted_stdout` and should not look for `stdout`.